Creating a new sub-agent in the shared library of Anthropic's Agent SDK workshop (anthropics/agent-sdk-workshop) comes down to adding one dictionary entry. You choose a string name for the specialist, such as `"translator"`, and map it to an `AgentDefinition` object that describes the sub-agent. Every sub-agent in the library is stored this way, in one Python dict found in `02-breakouts/_shared/subagent_library.py`. The name and type of that dict are:

```python
SUBAGENT_CATALOG: dict[str, AgentDefinition]
```